In a film-location scouting tool, a helper function insists that every request end with something from the user. So when Claude's online research halts early, the helper tacks on the word "Continue." before resending.

That line should go. The halt is `stop_reason: "pause_turn"`, which the Claude API returns when its server-side loop for tools such as web search or code execution reaches the iteration limit. The signal to resume is already in the paused response: the API detects its trailing `server_tool_use` block, the record of a tool call handled on the server, and resumes automatically. The client must not add a user message to prompt it.

The resumed request should end with the unchanged paused response as an assistant message. In Python:

```python
messages.append({"role": "assistant", "content": response.content})
# no {"role": "user", "content": "Continue."} after this
```

Send `messages` in a new request, and limit how many times the loop resumes.